A .NET developer maintains desktop software for auto repair shops and is adding repair summaries with Claude Opus 4.6 on Amazon Bedrock. His region is already saved in his AWS configuration file, yet the C# client doesn't appear to pick it up.

That behavior is expected for the version involved. The Anthropic C# SDK for the `bedrock-runtime` endpoint is installed at 0.14.1, from before API version `2026-10-21`, which models numbered 4.6 or lower don't support on Bedrock:

```bash
dotnet add package Anthropic.Bedrock --version 0.14.1
```

Version 0.14.1 can't read the region from the AWS configuration file, so he has to set the `AWS_REGION` environment variable. One more constraint applies to the project: if it also references the `Anthropic` package, that package must remain below version 13.